**Limiting hours-long Claude Code runs to certain groups**

Runs that last for hours and consume more tokens than a typical session are the reason for Claude Enterprise admins to pick who may use Claude Code dynamic workflows, the feature that carries a large engineering task through in one session. The organization-wide default is on. Members set to the "Custom" role still need one of their custom roles to grant the capability, because custom role capabilities are additive. A group is held back by keeping Claude Code dynamic workflows off in the role assigned to it.